**Q: After I added a second table to my query, my sums got much bigger with no error message. What's happening, and how do I confirm it?**

This matches what the `/validate-data` skill, in the data plugin of Anthropic's knowledge-work-plugins repository, calls join explosion: a many-to-many join silently multiplies rows, which inflates counts and sums. The skill's way to detect it is to compare the row count before and after the join:

```sql
-- Check row count before and after join
SELECT COUNT(*) FROM table_a;  -- 1,000
SELECT COUNT(*) FROM table_a a JOIN table_b b ON a.id = b.a_id;  -- 3,500 (uh oh)
```

In that illustration the count climbs from 1,000 to 3,500. When counts increase, the skill says to investigate the join relationship and ask whether it is really 1:1 or 1:many.